**Simultaneous requests and the prompt cache**

*Q:* I fire eight Claude API requests at once, all with an identical long prefix. One of them fills the prompt cache and the other seven read from it, right?

*A:* No. Requests sent at the same moment don't share a prompt cache, so don't plan on the seven benefiting from the first. This commonly comes up with subagents, which are independent subtasks run concurrently as separate requests, each with its own context. The fan-out still shortens the task, since it waits for the slowest piece rather than the sum, but leave shared-cache savings among those simultaneous requests out of your estimates. Judge the design on the whole task's seconds, quality and cost.